Priya runs a small marketing agency with a dozen clients, among them a dental clinic, two bakeries and a chain of laundromats. Each has its own listings and social accounts, and she wants to look after all of them from the assistant she already uses, Claude.

Windsor.ai for Local Business is a plugin listed in the Claude marketplace for this kind of work. Its stated purpose is to run the online presence of a local business, or of every location an agency manages, from Claude through Windsor.ai. It therefore suits both a single shop owner and an agency like Priya's with many locations. To get it, she opens the plugin's marketplace listing and chooses "Add to Claude". The plugin brings a connector, skills, slash commands and an agent called `local-business-analyst`.